A founder building a gardening-advice assistant on the Claude API likes how Claude Opus 5.6 answers her questions on claude.ai. Wanting to see what standing instructions the model gets there, she spent an evening asking it to repeat them and piecing together fragments.

That detective work is unnecessary. Those standing instructions are called a system prompt, and Anthropic publishes the one that Claude Opus 5.6 uses on claude.ai and in the Claude apps. It appears among the system prompts in the Claude Platform release notes:

https://platform.claude.com/docs/en/release-notes/system-prompts/claude-opus-5-6

The published text is described as the prompt for claude.ai and the Claude apps. She can read it as a reference while writing instructions for her own assistant, which calls the model with the ID `claude-opus-5-6`.